Strict tool use and JSON outputs, the two structured outputs features on Claude Platform, each work without the other and can also share one request. Strict tool use (`strict: true` on tools) validates tool names and inputs, while JSON outputs (`output_config.format`) set the response format. When both are on, a supported model such as `claude-opus-5-6` might call the tool first, producing a `tool_use` block, or answer with the JSON in a `text` block. Code has to check the type of every content block.